**Application-written tool calls and the alternative to them**

An application-written tool call delivers an untrusted file, one the user wouldn't expect Claude to trust, as tool output in a Claude API conversation. After the next user message, the application appends an `assistant` message containing a `tool_use` block, followed by a `user` message whose `tool_result` block holds the file's text. The alternative leaves the call to Claude: the application tells Claude to read the file with a tool and omits the text from that request. Either method serves when the file first loads and whenever it changes.